A game studio uses Claude Platform on AWS. One service on its build machines checks for queued agent jobs, and a second, already existing service pulls the organization's activity records. The platform engineer is writing permissions for both and wants to grant each only the action it needs.

Each endpoint maps to an IAM action, the named permission that AWS policies grant. The job checker calls `GET /v1/environments/{id}/work`, which lists pending work for a self-hosted sandbox. The `GetEnvironment` action authorizes it, and the endpoint became available on Claude Platform on AWS on June 10, 2026.

The records service calls the Compliance API Activity Feed at `GET /v1/compliance/activities`. That call is authorized by `ListComplianceActivities`, and it arrived on Claude Platform on AWS on June 9, 2026. The engineer allows `GetEnvironment` for the first service's call and `ListComplianceActivities` for the second's.